**Tired of rerunning until it looks right**

Callum writes listings for a real estate agency. His method is to send Claude the same short request several times and keep whichever description he likes best. Some days the first try works, and other days none do.

Rerunning a vague prompt leaves the outcome to chance. Claude Academy's Claude with Amazon Bedrock course teaches that being specific helps produce consistent, high-quality results, because it gives Claude a clear framework to work within. Callum can build that framework in three ways. He can use quality guidelines, which list qualities the output should have, such as "keep under 150 words" and "mention the number of bedrooms." He can use process steps, which are specific steps to follow, such as listing the home's features, picking the three strongest and then drafting. He can also put both in the same prompt.